`ant auth login` signs you in to the `ant` CLI, Anthropic's command-line tool for the Claude API.

```bash
ant auth login
```

Running it opens your browser. On the first sign-in there are up to two choices to make. You select an organization, if you belong to more than one, and after that you select a workspace.